In-house users of Anthropic's claude-for-legal commercial-legal plugin see no matter handling during NDA triage by default, because `Enabled` under `## Matter workspaces` in the practice-level CLAUDE.md is set to `✗` for them, and practice-level context is used. A team that has turned workspaces on without an active matter gets a question instead, with two options: run `/commercial-legal:matter-workspace switch <slug>`, or reply `practice-level`. This check is written into the instructions that the `nda-review` skill gives Claude.